A flower-delivery shop is adding Claude API calls to two services: an order router that has had a SPIRE identity for a year, and a brand-new card-message writer. The developer plans to invent fresh names for both.

Only the new service needs one. For Workload Identity Federation with SPIRE, each workload that calls the Claude API needs a registration entry, which maps its runtime selectors (for a Kubernetes pod, typically namespace and service account) to a SPIFFE ID, a URI of the form `spiffe://<trust-domain>/<path>`.

The order router is already registered, so the developer notes its existing SPIFFE ID and uses it in the `subject_prefix` of the Anthropic federation rule. The card-message writer has no entry yet and must be registered first, for example with `spire-server entry create`, after which its SPIFFE ID is used the same way.